**Monitoring and audit with your own collector**

Admins who relied on the Compliance API and Analytics API can cover many of the same capabilities after moving to Claude Desktop on a third-party provider (3P) by streaming data to a collector they run. Prompt and tool content is excluded unless they opt in, and then their collector is its sole destination. The default metadata still identifies the user and lists connected folder paths, and enabling skill scanning can put quoted skill text into a scan summary. The mechanism for all of this is OpenTelemetry export.